Managed Agents: Sentry is a scheduled Sentry triage agent built on Claude Managed Agents, available in Anthropic's claude-quickstarts repository. It demonstrates three things. Its deployment starts a session on a cron schedule with no host process. Sentry's Agent Plugin provides guided setup. A refreshable MCP OAuth credential is persisted in a vault and used for issue triage and Seer root-cause analysis.